An office manager at a furniture importer has found a translator for the company's product catalog while chatting with Claude. The ratings are good and the price fits the budget. She has the company card ready and asks a colleague whether she can pay right there in the conversation.

She cannot. She found the translator through Fiverr's MCP from the Claude marketplace, and its listing states: "All payments and project checkout happen on fiverr.com, not inside this MCP."

The work is divided between two places. Inside the conversation, Fiverr's MCP lets her search freelancers by skill or project type, check ratings, read reviews, browse gigs and pricing, and hand a brief to Mira, Fiverr's AI headhunter. Once she has chosen the translator, she goes to fiverr.com to complete the project checkout and make the payment.